**How to build the second request after Claude calls a tool (Messages API, raw JSON)**

These steps apply when a Claude Messages API response arrives with `stop_reason: "tool_use"`. The example uses `claude-opus-5-6` and a tool named `get_weather`.

1. Find the `tool_use` block in the response's `content`. It holds an `id` that identifies the call, the tool's `name`, and the `input` to run it with.
2. Run the tool in your own code with that input.
3. Copy the whole first request: `model`, `max_tokens`, `tools` and the original user message all go out again.
4. Append an `assistant` message whose `content` is the content of the first response. Include the `thinking` block if the response has one. It is required during tool use, even when its `thinking` text is an empty string.
5. Append a `user` message containing a `tool_result` block with the tool's output.
6. Set that block's `tool_use_id` to the `id` from step 1.

The `messages` array then looks like this:

```json
[
  { "role": "user", "content": "What should I pack for Lands End today?" },
  {
    "role": "assistant",
    "content": [
      { "type": "thinking", "thinking": "", "signature": "EosnCkYICxIMMb3L" },
      {
        "type": "tool_use",
        "id": "toolu_01T1x1fJ34qAmk2tNTrN7Up6",
        "name": "get_weather",
        "input": { "city": "San Francisco" }
      }
    ]
  },
  {
    "role": "user",
    "content": [
      {
        "type": "tool_result",
        "tool_use_id": "toolu_01T1x1fJ34qAmk2tNTrN7Up6",
        "content": "Morning fog, then sun. High of 64°F, wind 15 mph."
      }
    ]
  }
]
```

The value `toolu_01T1x1fJ34qAmk2tNTrN7Up6` appears twice, once as the call's `id` and once as the result's `tool_use_id`.